**Sending a version value when removing a group member**

A request that removes a User from an RBAC Group in the Claude API can carry a version string such as `2026-10-21`, but it is not required to. The request goes to the beta Remove RBAC Group Member endpoint, `DELETE /v1/organizations/rbac_groups/{rbac_group_id}/members/{user_id}`, and the optional header that holds the value is `anthropic-version`. In curl, the option looks like this:

```bash
-H 'anthropic-version: 2026-10-21'
```

Access is restricted to Claude Enterprise organizations, and membership of identity-provider-provisioned (`"scim"`) groups cannot be modified via the API.